**crm-autopilot: properties of the HubSpot call activity**

The log-call example of the crm-autopilot skill, in Anthropic's small-business plugin, writes a HubSpot call activity with four properties. Its made-up sample values are:

```
hs_call_title: Acme — technical deep dive
hs_call_body: "Meeting held; notes to be added."
hs_call_duration: 30 min
hs_timestamp: 10:00am today
```

`hs_call_title` holds the meeting title and `hs_timestamp` holds the meeting time. The activity is associated with the deal, Acme Q2 Expansion, and with two contacts: Sarah Lin, who already existed, and Ben Rivera, who was newly created.